**I was skimming the MCP calculator e2e tests in the Claude Agent SDK for Python, and I figured they only check that the final number comes out right. Is that all they look at?**

The result is only one of four checks. The `e2e-tests/` README says that each MCP (Model Context Protocol) calculator test in `test_mcp_calculator.py` validates the following:

1. Tools are actually called, shown by a `ToolUseBlock` being present in the response.
2. The correct inputs are provided to the tools.
3. The expected results are returned.
4. The permission system is enforced.

A right answer alone is therefore not enough, because the response must also contain a `ToolUseBlock` showing that a tool was called.